**What is inside the browser toolset's input tokens?**

*I add one short entry to `tools` for Claude's browser use tool. What exactly am I paying tokens for, and can I change it?*

```json
{ "type": "browser_toolset_20260801" }
```

That single entry stands for a set of member tools such as `navigate`, `read_page` and `screenshot`. The toolset definition overhead covers their definitions plus the tool use system prompt, about 6,600 input tokens per request with the default members. You can move the number either way. Enabling all four optional members adds about 880 tokens, and disabling members through the entry's `configs` lowers the count. At least one member must stay enabled, or the API returns an `invalid_request_error`.